**When the redirect names a different issuer than the metadata**

After you finish the browser part of an MCP OAuth sign-in, the authorization server redirects back to Claude Code, and the redirect can carry an `iss` parameter naming the issuer. Claude Code compares that value with the issuer in the server's OAuth metadata. When the two differ, the server's menu in `/mcp` lists the metadata's issuer as `expected` and the redirect's value as `received`, in the issuer mismatch error:

```text
Issuer mismatch in authorization response (RFC 9207): expected "https://auth.example.com", received "https://other.example.com"
```